**What belongs in the upgrade runbook for a shipping-label agent**

An engineer at a print-on-demand shop is writing the runbook for moving self-hosted Claude Managed Agents to each new release. The Kubernetes sandboxes already copy artwork in and label files out, and the draft treats that setup as a one-time job.

One piece of it repeats. File copying, part of the Files API in preview on self-hosted servers, runs in an extra container whose image is `cma-filesync`. Sandbox pods can't start without that image, so every upgrade includes building it again from the new release's archive. The runbook step sets `$REGISTRY`, `$TAG` and `$PLATFORM` as for the other images, and runs this in the archive's top directory:

```bash
docker buildx build --platform "$PLATFORM" -f kubernetes/filesync/Dockerfile -t "$REGISTRY/cma-filesync:$TAG" --push .
```